**Signature Errors and Failed Joins Compared in Zoom's Web Client View**

The Meeting SDK Web Client View preflight runbook, part of the Zoom plugin in Anthropic's knowledge-work-plugins repository, lists the credentials an integration needs and separately describes two failures in which those credentials are among the suspects.

Three groups of credentials are required. The first is the Meeting SDK app's Client ID and Secret. The second is the Meeting SDK signature/JWT, which the backend generates. The third is the meeting identifiers, `meetingNumber` and password, plus a ZAK for host start flows when one is needed.

| | 401 or signature error | UI loads but cannot join |
|---|---|---|
| Causes the runbook names | Backend signature claims, time skew, app credentials mismatch | Wrong role, ZAK or password field, or invalid meeting data |
| Credentials involved | Client ID/Secret and the signature/JWT | Meeting identifiers and ZAK |

The first failure concerns the app and the signature produced for it, and time skew (clocks that disagree) is a suspect alongside the credentials. The second concerns the particular meeting and the role in which the user enters it.

The runbook's quick probes cover both stages. One probe verifies that init and auth succeed ahead of any join or start attempt. Another verifies that the join or start flow finishes once on the target platform without stale state. A third looks at the meeting itself, checking that the core audio, video and share controls respond to the events expected of them.